What can Terraform read about a Managed Agents agent on Amazon Bedrock? Identity and labels come from `id`, `name`, `description`, `resource_arn` and `metadata`. History comes from `created_at`, `created_by`, `updated_at` and `archived_at`. Configuration comes from `model`, `system`, `tools`, `skills`, `mcp_servers`, `multiagent` and `execution_identity`. All of these are read-only attributes of `anthropic_beta_bedrock_agent`, a data source in the Anthropic Terraform provider.

```hcl
data "anthropic_beta_bedrock_agent" "lookup" {
  agent_id = "<agent ID>"
}

output "agent_metadata" {
  value = data.anthropic_beta_bedrock_agent.lookup.metadata
}
```